For months, Diego's slide to leadership has shown how many employees open Claude Cowork and how often. The chief operating officer has started asking what the company gets out of it, and the slide has no answer.

An enterprise Claude Cowork rollout tracks three questions: are people using it, how deeply, and is it paying off? Once the pilot has validated the approach and the rollout is scaling, Anthropic advises shifting the emphasis to the third question and focusing on outcomes that matter to leadership.

Diego changes two things. He pairs his quantitative data with qualitative examples, such as short case studies in which team leads illustrate real impact. He also establishes a regular reporting cadence, for example quarterly business reviews, so that stakeholders stay informed instead of requesting one-off updates.